The `anthropic_workspace_service_account` resource of the Anthropic Terraform provider makes a service account a member of a Claude API workspace. It identifies the workspace, the account and the role that the account holds there. This block adds a CI account to a research workspace as a developer:

```hcl
resource "anthropic_workspace_service_account" "ci" {
  workspace_id       = anthropic_workspace.research.id
  service_account_id = anthropic_service_account.ci.id
  workspace_role     = "workspace_developer"
}
```